**`ContentBlockSourceContent` (Claude Messages API)**

`ContentBlockSourceContent` is a union type in the Claude Messages API, meaning that a value of this type takes one of a fixed list of shapes. It has two variants, both of them objects: `TextBlockParam` and `ImageBlockParam`. The definition reads:

```
ContentBlockSourceContent = TextBlockParam or ImageBlockParam
```